The build machine at a small game studio keeps filling up. The person who maintains it finds a folder left behind for finished coding sessions and wonders whether cleanup can happen on its own.

The machine runs Claude Code's self-hosted runner, which keeps per-session directories under `<base-dir>/_sessions/`. Claude Code 2.1.268 added a flag that deletes each session's per-session directories there when the session ends:

```bash
claude self-hosted-runner --remove-session-state
```

The flag is off by default, so upgrading to 2.1.268 alone does not start the deletion. The maintainer has to add `--remove-session-state` to the command that launches the runner. Deletion is tied to the end of each session, and it covers that session's directories under `<base-dir>/_sessions/`.